**How do I tell whether a workflow run went local or to the cloud? TypeScript Agent SDK.**

Read `status` on the `WorkflowOutput` that the `Workflow` tool returns. A value of `"async_launched"` means an in-process run, and `"remote_launched"` means the run was dispatched to a cloud session. The optional `taskType` field describes the registered background task and lines up with the status: `"local_workflow"` goes with `"async_launched"`, and `"remote_agent"` goes with `"remote_launched"`. Because `taskType` can be missing, `status` is the field to branch on. In both cases `taskId` holds the background task identifier for the run. Either status only says that the invocation was accepted, so also check `error`, which is set when the script fails its syntax check and the run did not start.